A tutoring platform grades essay batches in the background. When a server restarts, its shutdown hook fires off an API request for every open conversation just to tell Claude that grading was interrupted. The developer suspects that these requests are wasted.

They are. Grading runs as an async tool call on the Claude API, and ending one early means writing a result with `status` set to `failed`. If the application has stopped work on the conversation, no request is needed. The hook adds the result to the stored `messages`, and it takes effect whenever that conversation is next sent.

A live conversation differs. Suppose a teacher cancels one batch and keeps chatting. There the `failed` result for that one call goes out in the next request. In both cases the platform's own code has to halt the grading, because the result only informs Claude.